On the fifth turn of a tutoring chat built on the Claude API, the request carries more than the student's newest question. It also includes the four earlier questions and the four earlier answers, because the full conversation history goes out with each call. Unless the application uses a message thread, a request holding only the latest message leaves the prior turns out. This requirement follows from the API being stateless.